`rect` is the bounding box property in the field info JSON that `extract_form_field_info.py` writes for fillable PDF forms, in the pdf skill of anthropics/skills. Its four values are in PDF coordinates, and y=0 is the bottom of the page. FORMS.md describes the property this way:

```
"rect": ([left, bottom, right, top] bounding box in PDF coordinates, y=0 is the bottom of the page),
```

When Claude analyzes the PNG page images to determine what each field is for, the skill tells it to make sure these PDF coordinates are converted to image coordinates.